**Q: Is single sign-on the only way to lock down access to our Claude organization?**

No. Beyond single sign-on (SSO), the Help Center documents three access-security controls for admins of a Claude organization. IP allowlisting restricts access and is covered in "Restrict access with IP allowlisting." Tenant restrictions have their own article, "Enforce tenant restrictions." Session security settings are covered in "Configure session security settings." Claude Academy's "Set up and govern Claude" page links all three in its Reference list, alongside the articles on SSO, provisioning, and roles and permissions. Open each article for the setup details of that control.